In an OpenTelemetry trace of a Claude request, two labels tell you where a span came from. Spans labeled "claude-platform" were emitted by the Claude API inside Anthropic; they are available on the Claude API only and need a Console destination pointing to your backend. Spans from the `anthropic` Python SDK in your own process carry whatever label you chose, such as "otel-cookbook". This tracing is beta, and span names and attributes may differ from one version to the next. Your label comes from the `service.name` resource attribute on the `TracerProvider`:

```python
provider = TracerProvider(resource=Resource.create({"service.name": "otel-cookbook"}))
```